Claude in Chrome has one piece of required context for logging sales calls: the user must log into both Google Calendar and Salesforce in Chrome before starting. With those two sessions active, Claude navigates between the applications to read meetings, look up contacts and create activity records. The extension, which is available to all paid plan users, uses these existing sessions rather than an API connection.